A print shop automates its desktop job-ticket program. Claude asks in one turn to click a field, type a quantity and capture the screen, and the typing step throws an exception. The developer is tempted to send one generic "something broke" message.

The computer use tool (`computer_toolset_20260801`) on the Claude API defines a per-action answer for such a batch, meaning several `tool_use` blocks in one response:

- The click succeeded, so it gets its normal result, such as `OK`.
- The `type` call failed, so it gets `is_error: true` and text describing what went wrong.
- The `screenshot` was never run, so it gets `is_error: true` with the halt text `Not executed: an earlier computer action in this turn failed.`

From these results Claude reads which actions worked, which one failed and which were skipped, then replans on its next turn.